To get long SQL scripts back sooner, the author of a database helper splits each job into pieces, sends them in parallel and stitches the answers together, sometimes badly. Fast mode offers a simpler route: the same model, producing up to 2.5x more output tokens per second at premium pricing. Time to first token is not what improves.

In the Messages API, a request opts in by including `speed: "fast"`. With the Python SDK and Claude Opus 5.5 on the Claude API:

```python
client = anthropic.Anthropic()

response = client.messages.create(
    model="claude-opus-5-5",
    max_tokens=4096,
    speed="fast",
    messages=[{"role": "user", "content": "Write a migration that splits the orders table"}],
)
```

Microsoft Foundry is the exception. There the deployment sets the speed, so the request leaves out `speed` and goes to a deployment of the fast mode model, whose ID ends in `-fast`.